# `initial_events` compared with the send-events endpoint

Claude Managed Agents offers two routes for getting the first input into a session, which is a stateful interaction with an agent. A client can create the session and afterwards post events to the send-events endpoint, or it can place the events in the `initial_events` array of the create request.

## What the two routes share

A seeded event is handled exactly as though it had been posted to the send-events endpoint the moment after creation. The platform validates it under the same content rules, stores it, and gives it a server-assigned ID. For a seeded list, all of this happens in list order and finishes before the create response comes back.

## Where they differ

| Question | Create first, send later | Seed with `initial_events` |
|---|---|---|
| State after creation | `idle`, no work started, sandbox provisioned on first need | `running`, provided that the list is non-empty |
| Calls needed to begin work | Two | One |
| An invalid first event | The session was already created | No session is created |

An empty `initial_events` array belongs in the left column, since it is treated as an omitted field.

The seeded route is also narrow in what it takes: at most 50 events, each of type `user.message` or `user.define_outcome`. The exclusions follow from timing. `user.tool_confirmation`, `user.tool_result` and `user.custom_tool_result` are the tool-result kinds, and at creation no agent turn exists yet for them to answer. `user.interrupt` is refused because there is no turn to stop.

One more exclusion affects people who also use scheduled deployments. A scheduled deployment has its own `initial_events`, which accepts `system.message`. A session's `initial_events` does not accept that type.